A logistics company archives the outputs of its analysts' claude.ai chats. In one chat, Claude ran a script that wrote several temporary spreadsheets before producing a final route summary. The archive tool's developer finds the summary but has spent a morning hunting for the temporary files.

The Compliance API for Claude Enterprise doesn't provide them. When a chat continues in a session in the cloud, files that Claude does not give the user stay in the session. Intermediate files that a script writes are an example. They are absent from both the `files` and `generated_files` arrays of Get chat messages, and no endpoint downloads them.

The archive can store what those arrays list. It can also keep Claude's work from each message's `content`, where `tool_use` blocks hold a tool's `name` and `input`, and `tool_result` blocks hold its output, matched by `tool_use_id`.